**Checking Scribe endpoints against Zoom's official definition**

To compare an endpoint list with Zoom's own OpenAPI definition for AI Services, the document to open is https://developers.zoom.us/api-hub/ai-services/methods/endpoints.json. For the requests themselves, the base URL is `https://api.zoom.us/v2`. Both values are given in `ai-services.md`, the "Zoom AI Services API" reference in the partner-built Zoom plugin for Claude, which names that JSON file as canonical. The plugin is part of Anthropic's knowledge-work-plugins repository on GitHub.